The same reminder, "look up the room before booking it", appears in all six tool descriptions of Hana's office-booking agent. She copies it by hand whenever she adds a tool and would prefer one place for guidance that covers the whole set.

Her tools belong to an in-process MCP server made with `createSdkMcpServer()` in the TypeScript Agent SDK, and that function has an optional `instructions` string for server-level guidance. The text is returned from `initialize` and surfaced to the model as an MCP instructions block:

```typescript
import { createSdkMcpServer } from "@anthropic-ai/claude-agent-sdk";

const server = createSdkMcpServer({
  name: "booking",
  instructions: "Look up the room before booking it.",
  tools: bookingTools, // definitions created with tool()
});
```

Hana writes the reminder there once and leaves each tool's description to say what that tool does.